**Requirements changed halfway through a long agent run. Must I start over to give it new standing context?** *Using Claude Managed Agents sessions.*

No. Put an event of type `system.message` in the `events` array of a SendEvents request (`client.beta.sessions.events.send` in Python and TypeScript). It uses the same envelope as a user message:

```json
{
  "events": [
    {
      "type": "system.message",
      "content": [{ "type": "text", "text": "Report all measurements in metric units." }]
    }
  ]
}
```

Managed Agents (beta) appends that system-level context, and it applies to this turn and to later ones. The condition is model support, which is checked against the agent's primary model and no other. Claude Opus 4.8 and later qualify, for example, while Claude Sonnet 5 does not.